**Keeping `@Claude` to your own organization across Grid workspaces**

In a channel shared by several Slack Enterprise Grid workspaces, you may want only people in your Claude organization to get answers. That takes a check on the sender's Claude account or role that ignores which workspace the message came from. The side effect is that someone in one of your paired workspaces without the account or role is shut out as well. Claude Tag performs this check when an Owner turns on **Restrict to your organization** (Team plan) or **Restrict to roles with Claude Tag access** (Enterprise plan).